Someone who pays for Claude Pro, Max, or Ultra and cannot find an invoice from Anthropic should check where the subscription was bought. A purchase made through Claude for iOS or Claude for Android is billed directly by the app store (the Apple App Store or Google Play), so the receipt sits in that app store account. Only people who bought their plan on the web receive Anthropic-issued invoices.